**Missing New button for Claude Code self-hosted environments**

*Q: I opened the Cloud environments admin page to add a self-hosted environment for Claude Code, and there's nothing to click. I assumed being on Enterprise was enough. Is the page broken?*

The page is most likely fine; the plan alone doesn't switch the feature on. Self-hosted environments, which run Claude Code cloud sessions on your organization's own infrastructure, are in public beta on Team and Enterprise plans, and they have to be enabled first.

Someone with the Owner role must turn on **Allow self-hosted environments** on the **Cloud environments** admin page at https://claude.ai/admin-settings/cloud-environments. The **New** button stays hidden until that setting is on. Once an Owner enables it, the button appears and the environment can be created.